# A handler that crashes on some uploads

A publishing house's Python service screens manuscripts that staff upload to Claude. It reads `labels` from every request and throws `KeyError` on a few.

The service is an AI security server for Inference hooks (Claude Enterprise only). With file checks (beta), it receives a file frame per covered upload. There, `file.sensitivity_labels` reports Microsoft Purview sensitivity labels (MIP labels), and its fields depend on `type`:

| `type` | Extra field |
| --- | --- |
| `found` | `labels` |
| `unreadable` | `reason` |
| `not_checked` | `reason` |
| `not_applicable` | none |

`labels` holds 0 to 16 entries in no set order, so position means nothing, and an empty list means Anthropic found no label. Neither `found` nor `not_applicable` has `reason`.

```python
info = frame["file"]["sensitivity_labels"]
if info["type"] == "found":
    ids = {l["label_id"] for l in info["labels"] if l["type"] == "mip"}
elif info["type"] in ("unreadable", "not_checked"):
    reason = info["reason"]
```